End-to-end encryption, and requests that stay off the public internet, are the two properties that ASAPP credits for letting it handle sensitive customer data without compromise, something it considers essential for enterprise clients. The contact center AI company gets them by reaching Claude through Amazon Bedrock. The claim, quoted in Anthropic's case study of ASAPP, was made by its VP of AI Engineering, Nirmal Mukhi.